Mutability and millisecond precision loss are the two reasons the JavaScript `Date` is ruled out as the data model in the TypeScript port of toml 0.10.2. Dates and times are instead held as their components along with the raw offset string, and `toISOString()` supplies the output. According to `examples/run1-toml/RULEBOOK.md` in anthropics/code-migration-kit-with-claude-code, Python's `datetime`, `date`, `time` and `TomlTz` map to three classes in `tz.ts` named `TomlDateTime`, `TomlDate` and `TomlTime`.